**Q: Claude Academy updated a course while I was halfway through it. Am I back to zero? And could an update cancel a badge I earned on another course last month?**

No on both counts. After an update, the quizzes you've passed still count as passed, so you never restart from the beginning. What can happen mid-course is that you occasionally find new or changed lessons or quizzes, and those need finishing before your completion badge is issued.

As for a badge you already hold, it remains valid, because a course update never revokes one. You also don't have to repeat a completed course, unless Anthropic announces otherwise.